**Answering stakeholders' questions in one nonprofit document**

Readers of a nonprofit's annual results bring predictable questions, and Claude answers each with its own section after searching the uploaded data for the best evidence. Busy executives get highlights in the Executive Summary, while newcomers learn how the programs work in the Program Overview. Results appear under Outcomes & Impact, and reach is shown in Participant Demographics. Stories and quotes make up the Narrative Elements, stewardship of money is covered by the Financial Overview, and plans appear as Forward-Looking Goals. These seven parts form the impact report that Claude produces.